**Worked example: querying MongoDB from an agent's `bash` tool**

Suppose a developer is running the self-hosted sandbox from the MongoDB Atlas cookbook for Claude Managed Agents (anthropics/claude-cookbooks) and wants the agent to read five documents from a collection.

First, the developer sets the optional connection string on the host, before running `./start.sh`:

```sh
export MONGO_URI="mongodb+srv://<user>:<password>@<cluster>/"
```

The variable travels from the host poller to `on-work.sh`, which forwards it into each per-session container.

That container comes from a `Dockerfile` with a pinned `ant` CLI, `WORKDIR /workspace` and `ENTRYPOINT ["ant","beta:worker","run", …]`. The CLI supplies the toolset of `bash`, `read`, `write`, `edit`, `glob` and `grep`. It also owns heartbeat, backlog reconcile, SSE and the work-item force-stop on exit.

Because `bash` executes inside the container, the agent can build a `pymongo` client from the environment:

```sh
python3 -c 'import os; from pymongo import MongoClient; \
c = MongoClient(os.environ["MONGO_URI"]); \
print(list(c["mydb"]["mycoll"].find({}, {"_id": 0}).limit(5)))'
```

The command prints up to five documents from `mycoll` in `mydb`, with the `_id` field left out.

The example also shows the trade-off: an agent that can run this command can read the full `MONGO_URI`. The sandbox's README says this is fine when the task is trusted. A developer who wants least privilege can swap the built-in toolset for a custom worker tool that exposes a narrow `mongo_query(...)` instead of the raw URI.

A developer who would rather use the MongoDB shell adds `mongosh` to the image from MongoDB's apt repo and runs:

```sh
mongosh "$MONGO_URI" --eval '…'
```